# Architecture Sketch: Routing Requests Across Current Claude Models

A support product once sent every ticket to Claude Opus 4.5, which is now deprecated. Its rebuilt router spreads traffic over four current Claude models, and each route records price, thinking mode and cache-read rate.

| Route | Input / output per MTok | Thinking | Default effort |
| :-- | :-- | :-- | :-- |
| Claude Haiku 5.5 | From $0.10 / $0.50 | Adaptive | `medium` |
| Claude Sonnet 5.6 | $2 / $10 | Adaptive, always on | `medium` |
| Claude Opus 5.6 | $4 / $20 | Adaptive, always on | `medium` |
| Claude Fable 5.2 | $8 / $40 | Adaptive, always on | `high` |

Size plays no part in the routing, because all four share a 1M-token context window and a 128K max output on the synchronous Messages API.

Recency can matter. The reliable knowledge cutoff, the date through which knowledge is most extensive and reliable, is October 2026 for Sonnet 5.6 and Opus 5.6 and June 2026 for Fable 5.2 and Haiku 5.5.

The thinking control changes. Claude Opus 4.5 uses extended thinking, where a developer sets `budget_tokens` by hand, and its effort defaults to `high`. Under adaptive thinking the model chooses how much to think, and effort steers that choice.

Cache reads need a per-route rate. Fable 5.2 bills them at 2.5% of base input, a rate it shares with Claude Fable 5.1, Claude Mythos 5.2 and Claude Mythos 5.1. Opus 5.6 and Sonnet 5.6 bill 5%, as do Claude Opus 5.5 and Claude Sonnet 5.5. Other models, such as Opus 4.5, bill 10%. A cache read therefore costs $0.20 per MTok on both Fable 5.2 and Opus 5.6.